The settings screen of a note-taking app has a dropdown of Claude models, and its maintainer keeps the entries in a hard-coded Go slice that he edits by hand. He would prefer to fill the dropdown from the API and to look up the one entry a user saved earlier.

`client.Models` in the Anthropic Go SDK (anthropic-sdk-go) serves both needs. `client.Models.List` takes an `anthropic.ModelListParams` value, sends GET /v1/models, and returns `(*pagination.Page[anthropic.ModelInfo], error)`, a page of model records. `client.Models.Get` takes a model ID string and an `anthropic.ModelGetParams` value, sends GET /v1/models/{model_id}, and returns `(*anthropic.ModelInfo, error)` for that single model. Both calls begin with a `context.Context`.

```go
// fill the dropdown
page, err := client.Models.List(ctx, anthropic.ModelListParams{})

// look up the saved choice
info, err := client.Models.Get(ctx, modelID, anthropic.ModelGetParams{})
```